To see where a Claude artifact came from and where it went, read the two folder IDs (`cfld_...`) on a `claude_artifact_moved` activity from Anthropic's Compliance API endpoint `GET /v1/compliance/activities`. A missing destination means the artifact was left outside any folder. A missing origin is ambiguous: the artifact may have been in no folder, or the earlier folder could not be determined. The origin field is `previous_parent_claude_artifact_folder_id`, and the destination field is `parent_claude_artifact_folder_id`.